At a game studio, artists use Macs and the engine programmers use Windows PCs. The admin has placed the Box secret script at `/opt/corp/bin/box-mcp-secret` on the Macs and `C:\Program Files\Corp\box-mcp-secret.cmd` on the PCs, and now finds room for just one path in the form.

That limit is real. For Claude Desktop on third-party inference, a managed MCP server entry in the Enterprise Admin Console holds a single **Client secret helper script** path. A fleet with both macOS and Windows devices needs one Box entry for each operating system.

She clicks **Add → Blank** twice under **Managed MCP servers**, naming the entries `Box-macOS` and `Box-Windows` and giving each its own script path. Per-group permission policies then decide which users receive which entry.